**Worked example: a BigQuery analysis Skill split by business domain**

Suppose you are writing an Agent Skill that helps Claude analyze company data in BigQuery. The data covers four business areas, and a question about sales has no use for the finance or marketing material. The domain-specific organization pattern gives each area its own file:

```
bigquery-skill/
  SKILL.md            (overview and navigation)
  reference/
    finance.md        (revenue, billing metrics)
    sales.md          (opportunities, pipeline)
    product.md        (API usage, features)
    marketing.md      (campaigns, attribution)
```

`SKILL.md`, the Skill's main instruction file, describes every dataset in a single line with a link. It can also offer grep commands for locating a particular metric:

````markdown
# BigQuery Data Analysis

## Available datasets

**Finance**: Revenue, ARR, billing → See [reference/finance.md](reference/finance.md)
**Sales**: Opportunities, pipeline, accounts → See [reference/sales.md](reference/sales.md)
**Product**: API usage, features, adoption → See [reference/product.md](reference/product.md)
**Marketing**: Campaigns, attribution, email → See [reference/marketing.md](reference/marketing.md)

## Quick search

Find specific metrics using grep:

```bash
grep -i "revenue" reference/finance.md
grep -i "pipeline" reference/sales.md
grep -i "api usage" reference/product.md
```
````

Now a user asks about sales metrics. Claude needs only the sales-related schemas in `reference/sales.md`, while the finance and marketing material can be left alone. The split exists for that reason: irrelevant context is not loaded, fewer tokens are spent, and what Claude does load pertains to the question.

As the domain files grow, watch their length. Any reference file that runs longer than 100 lines should begin with a table of contents, such as a `## Contents` list. With that list at the top, even a partial read shows Claude everything the file covers, and Claude can then read all of it or jump to one section.